**A contextual retrieval prompt for Claude**

The contextual retrieval prompt asks Claude for a snippet that places one chunk of a split document within the whole. It opens with the instruction, gives the full text in `<document>` tags, gives the chunk in `<chunk>` tags, and closes by limiting the answer to the context alone. The placeholders `{source_text}` and `{text_chunk}` are filled in for each chunk.

```
Write a short and succinct snippet of text to situate this chunk within the
overall source document for the purposes of improving search retrieval of the chunk.

Here is the original source document:
<document>
{source_text}
</document>

Here is the chunk we want to situate within the whole document:
<chunk>
{text_chunk}
</chunk>

Answer only with the succinct context and nothing else.
```